**Q: I remember the footnote box width in Anthropic's pitch-deck skill being 32.5cm for widescreen slides and 24cm for 4:3. Do I have that right?**

You do. The pitch-deck skill, part of the Pitch Agent plugin in Anthropic's financial-services repository, lists content overflow among the common failures when Claude populates an investment banking pitch deck template. Its solution is to set explicit box widths. For footnote boxes it gives two figures that depend on the slide's aspect ratio: 32.5cm on 16:9 slides and 24cm on 4:3 slides. The skill separately requires that all content stay within the slide edges.